**No ERP connection, no quality document library. What happens to the supplier escape chain?**

It keeps going and says what was missing. Under the `supplier-escape-to-alternate-source` skill in Claude for Manufacturing, if the ERP (NetSuite or Infor M3) is unavailable, the demand picture and vendor list come from documents or are asked for, and the sourcing package states which route was used. If the quality document library is unavailable, the recurrence check reports "no searchable history available" instead of staying silent. The skill can run with no connector at all, on pasted findings, uploaded drawings and file exports.